Retrieving voicemails from Zoom Phone begins with a choice between one person and the whole account. For one person, the request is a GET to `/phone/users/{userId}/voice_mails`, and the Zoom Phone API names that operation `phoneUserVoiceMails`. For the account, the GET goes to the shorter path `/phone/voice_mails`, whose operation ID is `accountVoiceMails`. With the base URL given in the Zoom plugin's Phone reference (anthropics/knowledge-work-plugins), the two requests look like this:

```
GET https://api.zoom.us/v2/phone/users/{userId}/voice_mails
GET https://api.zoom.us/v2/phone/voice_mails
```